"What would tie my inspection records to my order records?" a quality engineer asks before letting any tool merge them. He has no wish to invent a new numbering scheme for the plant.

The data-consolidate skill in Claude for Manufacturing, Anthropic's plugin for plant work, joins records on identifiers the plant already has. Its keys are six: part number, production work order, sales order, lot, asset and supplier. The join itself is organized around five anchors: part, production work order, sales order, lot and asset. Supplier is one of the keys but is not among the five anchors.

Before the join, the skill normalizes the keys and logs every rule that fires. After it, any key that failed to match is classified, so the engineer's unmatched records come back explained.